An older Console Admin API key can be valid and still be rejected with a 403 on one part of the Claude Compliance API. This happens when the key was created before that part became available to the organization. Creating a fresh Console Admin API key while access is in place resolves the error. The requests affected by this rule are those for Safety Cases, on the Safety Cases API.